**Built-in commands, bundled skills and bundled workflows in Claude Code**

Claude Code includes three kinds of commands. Built-in commands, the majority, have their behavior coded into the CLI. Bundled skills work like skills you write yourself: each is a prompt handed to Claude. Bundled dynamic workflows fan work out across many subagents and run in the background. Skills are also the route for adding commands of your own to Claude Code.